An agent that translates a mobile app's string files opens them one per response, even when the files have nothing to do with each other. Its developer wants a nudge toward batching that appears fresh at every step of the loop.

Per-turn reminders in a tool loop are the main use for turn-scoped system messages in the Claude Messages API. The feature is in beta behind the `mid-conversation-system-clear-at-2026-08-21` header. Whenever the model should see the nudge, append a new copy after the `user` message that carries the `tool_result` blocks:

```json
{
  "role": "system",
  "clear_at": "next_user_message",
  "content": "Request independent reads in one turn."
}
```

A new copy is needed each time because the next tool-result message counts as a user message and clears the previous one. All of a round's results belong in one user message, with the reminder after it. Claude Sonnet 5.5 might ignore a reminder that follows every tool result, so send reminders less often on that model.